# Reading organization settings changes in the Claude Compliance API

The Claude Compliance API lists an organization's activities through `GET /v1/compliance/activities`. One kind of activity in the response, `ClaudeOrganizationSettingsUpdated`, reports changes to organization settings. Its `updates` array holds a separate object for each setting change. Each object names its setting in `type` and describes the change with two fields: `previous_value`, the value immediately before the change, and `current_value`, the value immediately after it. Both are optional and nullable. Around the array, the activity can also carry `id`, `attestations`, `created_at`, `organization_id` and `organization_uuid`, all of them optional.

Many settings are simple switches whose values are a boolean or null. Four examples follow.

| `type` | Setting that changed |
|---|---|
| `code_execution_enabled` | Code execution, which lets Claude run code and create files |
| `voice_mode_enabled` | Voice mode, meaning spoken conversations with Claude |
| `artifact_motion_record_enabled` | Members recording their screen, camera and microphone and adding the recording to a Motion piece |
| `claude_in_xcode_enabled` | Members using Claude in Xcode |

An `updates` array in which code execution was turned on and Claude in Xcode was turned off looks like this:

```json
[
  {
    "type": "code_execution_enabled",
    "previous_value": false,
    "current_value": true
  },
  {
    "type": "claude_in_xcode_enabled",
    "previous_value": true,
    "current_value": false
  }
]
```

The time and the organization belong to the enclosing activity, so a reader takes `created_at` and the organization fields from there and the before and after values from each update.